**Briefing: tools and approvals in the Shippo connector for Claude**

*What it is.* The Shippo connector gives Claude access to Shippo, the multi-carrier shipping software, and performs shipping tasks against the user's Shippo account.

*Tools.* The connector exposes four tools, named as follows:

```
shippo_list_tools
shippo_describe_tool
shippo_read_execute_tool
shippo_write_execute_tool
```

*Read and write.* Reading and writing are kept in separate tools, a division visible in the last two names, `shippo_read_execute_tool` and `shippo_write_execute_tool`. The listing in the Claude marketplace gives the purpose in one sentence: "Read and write are separate tools, so state-changing actions can require approval." A state-changing action is one that alters something instead of only looking at it. The wording is "can require": the separation makes approval possible for such actions.

*Sign-in.* Authentication is a single step. The user signs in once with Shippo over OAuth.

*Scope of work.* The connector's functions go beyond the label for one parcel. It handles customs for international orders, schedules pickups, generates manifests, and runs batch shipments. These four functions are carried out against the user's Shippo account, like the rest of the connector's work.

*Points to remember.* The tool count is four, and every name begins with `shippo_`. The sign-in method is OAuth with Shippo, done once. The tool for reads is distinct from the tool for writes, which is the reason an action that changes state can be made subject to approval.